Anthropic's case study on Kodif, a customer support automation platform built on Claude in Amazon Bedrock, reports Dollar Shave Club's automation rate in two different ways. The summary list near the top says Kodif automates 65% of Dollar Shave Club's support tickets. Later, in the discussion of results, the same document says Dollar Shave Club achieved 75% automation. The case study does not explain the difference.